Anthropic's Messages API does not accept an assistant message that is empty, so a client that replays its history must not store an empty reply. The Model Context Protocol chatbot in the Python "Build an MCP client" tutorial (MCP Python SDK 2.4.0 or higher) applies this rule when Claude finishes with a `stop_reason` that is none of `tool_use`, `max_tokens` and `refusal`. An empty reply is skipped and the loop still ends. The guard is a truth test on `response.content`:

```python
if response.content:
    self.messages.append({"role": "assistant", "content": response.content})
```